**We ship a Claude Code plugin and also run an MCP server. Where should our skills go?**

It depends on whether the skill changes from one customer to the next. A skill whose content is identical for everyone belongs in the Claude Code plugin. Keep in mind that connecting to your MCP (Model Context Protocol) server doesn't deliver plugin skills: those users have to have the plugin as well.

A skill whose content varies with the user's account on your service, for example with the account's organization, role, or settings, should be served from the MCP server instead. Before going that route, look at the requirements and limits for MCP skills, including which users can use them and which features they lack. Pick one home per skill, since a skill in both places can appear twice.